**I believed adding a tool to `configs` was enough to exclude everything unlisted. How do I really end up with just two built-ins?**

Listing tools in `configs` only overrides the defaults for those tools, and a bare `agent_toolset_20260401` in Claude Managed Agents enables all eight built-ins. To restrict the agent to a subset, set `"enabled": false` in `default_config`, then opt each wanted tool back in with `"enabled": true`:

```json
{
  "tools": [
    {
      "type": "agent_toolset_20260401",
      "default_config": { "enabled": false, "permission_policy": { "type": "auto" } },
      "configs": [
        { "name": "bash", "enabled": true },
        { "name": "read", "enabled": true }
      ]
    }
  ]
}
```

This leaves `bash` and `read` on, both under the `auto` policy, where the server evaluates each call.